Auto mode in Claude Desktop's Code and Cowork has a built-in safety check that runs on a model, and Claude Code picks that model unless an administrator names one. Setting `CLAUDE_CODE_AUTO_MODE_MODEL` on a device stopped counting in Code with version v5.11492.0, released on 2026-11-12. In third-party (3P) deployments, that release introduced a configuration setting for the choice, `autoModeClassifierModel`. The chosen model is not used for actions that the provider reviews on its own.